`text_stream` is an iterable on the stream object that `client.messages.stream()` provides in the Anthropic Python SDK. It yields the text of a Claude Messages API response as it arrives. The stream is opened as a context manager with `with`, and the loop runs inside it. This example sends "Hello" to `claude-opus-5-6` and prints each piece of the reply:

```python
client = anthropic.Anthropic()

with client.messages.stream(
    max_tokens=1024,
    messages=[{"role": "user", "content": "Hello"}],
    model="claude-opus-5-6",
) as stream:
    for text in stream.text_stream:
        print(text, end="", flush=True)
```